**Q: We're redesigning as we migrate. I assume we can still have two agents translate the same files, compare the results, and keep the better version as a head start?**

No on both counts, according to step 2 of Anthropic's code migration process (July 16, 2026). Comparing two translations to stress-test the rules works only for structure-preserving migrations, where two translations of the same file are comparable line by line.

For a redesign like Mike Krieger's Python-to-TypeScript port, the rulebook is a design document. The equivalent test is to attack that document directly with adversarial reviewers and then validate it with a disposable end-to-end run.

In either case, throw out any translated files. The goal of the step is to refine the rules, not to make incremental progress.